A community theatre controls its stage lights from an iPad app written in Swift. Claude calls tools to set cues, and the app keeps those calls in dictionaries and turns them back into JSON for the next request. Printed side by side, two requests hold the same data, yet earlier turns are processed afresh.

The likely cause is key order. Claude prompt caching needs prompt segments that are 100 percent identical, and some languages, Swift and Go among them, randomize key order during JSON conversion. A `tool_use` content block, which records a tool call in the conversation, can then have its keys in one order on one call and in another on the next, which breaks the cache.

Verify that keys in `tool_use` blocks are serialized in a stable order on every request. Cache diagnostics can also help, since it reports which part of the prompt diverged between consecutive requests.